A criminal defendant who used a consumer AI account by himself, with no involvement from his lawyers, was denied privileged work-product status by a court in February 2026. Two things drove the result: the account's consumer privacy terms and the lack of direction from an attorney. For legal teams weighing Claude, Anthropic notes (as its June 2026 perspective, not legal advice) that the ruling did not address lawyers who use enterprise tools, and that privilege for enterprise-level AI directed by an attorney remained an open possibility. The case is *United States v. Heppner* (S.D.N.Y.).